**Q: If I set this on my self-hosted Claude Managed Agents server and nothing else, who can scrape it?**

```
OTEL_METRICS_EXPORTER=prometheus
```

Only the same machine. With no address set, the Prometheus metrics endpoint listens on `localhost:9464`. The endpoint is off until you turn it on, and it never asks for a credential, so its listening address decides who can read it.

The answer differs on Kubernetes. When you turn the endpoint on through the server Helm chart, it listens on port 9464 of every server pod. Anything with a route to a pod's address can then read the metrics, unless a NetworkPolicy blocks that traffic. Add such a policy if only your scraper should have access.